A regional hospitality group is hiring a dozen event coordinators next month. Marcus, the systems administrator, wants them to have the same tool connection in Claude as the rest of the events team, without walking each new hire through setup.

Claude's enterprise-managed authorization, announced in beta on June 18, 2026, handles this through the company's identity provider (IdP), starting with Okta. Marcus authorizes the MCP connector once. Teams then get access through their existing IdP groups and roles, so access follows the groups the company already maintains. Coordinators who belong to a group with access find the connector in place the first time they open Claude. The feature is in beta on Team and Enterprise plans, and the hospitality group has to apply for access before Marcus can use it.